**I hit Unlink at the top right of a customer's profile page, and our test app lost the customer too. Bug?**

That's the expected behavior. On the Claude Console's User profiles page, **Unlink** acts on the whole profile: it ends the profile's Linked billing connections to every one of your apps, and test apps count. The button appears in two spots, a profile's row menu and the top right of the profile's own page, and both have this wide scope. Only members with the Admin role see it.

For a single app, use **Unlink** in the customer's row menu under **Linked customers** on that app's **Overview** tab. To restore the test app's connection, send the customer to approve again with the same profile. Linked billing is part of the Claude Platform OAuth beta.